During a code review at a travel startup, Oskar sees a teammate's function that reads one federated access policy from Claude and another that edits it. The two functions send requests to an identical URL, and he suspects a copy-and-paste mistake.

The code is correct as long as the methods differ. In the Claude API's beta organization reference, a single federation rule is addressed by its ID, and that path serves two endpoints:

```
GET  /v1/organizations/federation_rules/{federation_rule_id}
POST /v1/organizations/federation_rules/{federation_rule_id}
```

**GET** retrieves the rule (Get Federation Rule), and **POST** updates it (Update Federation Rule). Oskar should also check the credential. Both endpoints require an OAuth access token with the `org:admin` scope, from `ant auth login --scope org:admin` or a workload identity federation rule. If the teammate's code supplies an Admin API key, it will not be accepted.